**What fields come back from `GET /v1/organizations/me`?**

*Writing a struct for the response. Object name and field list?*

The Claude API's Get Current Organization endpoint returns an `OrganizationInfo` object, which describes the organization associated with the authenticated API key. It has three fields:

- `type`: the object type, always `"organization"`.
- `id`: a string with the organization's ID, in UUID format.
- `name`: a string with the organization's name.

Your struct therefore needs `type`, `id` and `name`. A filled-in example:

```json
{
  "id": "12345678-1234-5678-1234-567812345678",
  "name": "Organization Name",
  "type": "organization"
}
```